# Planning a maintenance window for a single-host MCP tunnel on Docker Compose

Suppose one Docker Compose host carries a Claude Enterprise MCP tunnel and its `config/` files need an edit. The plan has to account for a pause in service.

**What members experience.** In a normal redeploy, the host accepts no new requests until two things have happened: the open calls have ended, and the new tunnel client has connected. The stopping tunnel client allows open calls up to 60 seconds.

**Why a proxy restart is not a shortcut.** Restarting only `mcp-proxy` can cut open calls. The `mcp-proxy` and `tunnel-client` containers are therefore created again as a pair, from the install's deployment directory:

```bash
docker compose stop tunnel-client &&
  docker compose up -d --force-recreate mcp-proxy tunnel-client &&
  sleep 5 && docker compose logs mcp-proxy
```

**What to check during the window.** The proxy's log shows `mcp-proxy listening`. The output of `docker compose logs tunnel-client` shows `relay authenticated` and contains no `at capacity` line. A tunnel client log that differs is diagnosed from the tunnel client errors.

**When no pause is acceptable.** A separate no-gap procedure starts a second Compose project from the same directory before the first one stops. It requires all four of these conditions:

* The tunnel is below its tunnel client limit.
* `docker-compose.yaml` defines no service besides `setup`, `mcp-proxy`, and `tunnel-client`.
* The file has no `name`, `networks`, `ports`, `container_name`, or named volume.
* The MCP servers don't use the first project's Docker network, since the new project gets its own.

If any condition fails, schedule the normal redeploy with its gap.